**Engagement State Layer (Zoom plugin, Contact Center architecture)**

The Engagement State Layer is the second layer in the Zoom Contact Center architecture laid out by the partner-built Zoom plugin in Anthropic's knowledge-work-plugins repository. It holds three things: the current `engagementId`, which identifies the engagement in progress; the engagement status, whose listed values are `start`, `hold`, `resume`, and `end`; and draft data scoped to that engagement.